**I'm new to this. If the Claude Security plugin suggests a fix, I'm still the one who has to look it over and put it in, correct?**

Correct. With the Claude Security plugin for Claude Code, you review and apply any suggested patch or fix yourself. Anthropic stated this in its Nov 24, 2026 changelog entry, which announced findings triage, attack surface analysis and pull request review in beta: "You review and apply any suggested patch or fix yourself."

In practice, a suggestion from the plugin is a proposal. You read the patch, decide whether it is right, and make the change.